**Validating host input before sending it to the Claude Tag API**

A form or script that collects hosts for allow and block entries can reject several inputs early: `https://example.com` has a scheme, `example.com:443` has a port, `example.com/docs` has a path, `localhost` has no dot, and `*.com` is a wildcard over a top-level domain. None of these is accepted in a domain entry's `hosts` list. The forms that are valid look like `example.com`, `*.example.com` or `*`, with `*` reserved for an allow entry that lists no other host. The Claude Tag API is in beta and serves Claude Enterprise organizations only.